Aiko, a freelance developer embedded with a client, finds that her claude.ai skills don't sync into Claude Code on the client's laptop. She sets the option to `true` in her own settings, and nothing changes.

`syncClaudeAiSkills`, `syncClaudeAiPlugins` and `useAutoModeDuringPlan` can only deny. A `false` from any admin source (remote settings, an MDM or OS-level policy, or a managed settings file) turns the behavior off. If the client's policy holds this, the client's administrator has to change it:

```json
{
  "syncClaudeAiSkills": false
}
```

Aiko should check her own files too, because a `false` in user or local settings can turn the behavior off on her machine. One exception covers `useAutoModeDuringPlan`: a `false` in a user or local file that she leaves out with an option such as `--setting-sources` doesn't count. Ignoring a left-out file requires Claude Code v2.1.314 or later.